Strict tool use concerns one side of a tool call on Claude Platform: the input. A tool is something a developer makes available for Claude to call, and each call comes with inputs that Claude supplies. Strict tool use enforces JSON Schema compliance on those inputs. For a tool whose schema describes two numbers to add, the inputs Claude sends are what gets held to the schema.